**Q:** Our coding agent spends most steps reading files and renaming things, then every so often hits a design decision that's really tricky. Same endpoint also answers quick user questions. Is there a Claude feature built for that kind of unevenness?

**A:** Adaptive thinking fits both halves of that workload. It is the mode in which Claude, on supported models such as Claude Sonnet 5.6 or Claude Opus 5.6, decides per request whether to reason and how much, with no token budget from you.

Two situations suit it in particular. One is traffic that mixes hard and routine requests, like your endpoint. The other is agent work where the need for reasoning changes from step to step, like your file reads followed by a design decision. The routine steps stay fast, and the difficult ones get the reasoning they call for.